**Labeling thinking and response in streamed Claude output**

*My TypeScript CLI streams from the Claude API, and thinking runs straight into the answer. How do I know when one part ends up being followed by another so I can print a header?*

Listen for `content_block_start`. A response is made of content blocks, and this event signals that a new one is beginning. Its `event.content_block.type` names the kind, such as `"thinking"` or `"text"`, so you can print a label before that block's deltas (its incremental content) arrive.

```typescript
const stream = client.messages.stream({
  model: "claude-opus-5-6",
  max_tokens: 64000,
  thinking: { type: "adaptive", display: "summarized" },
  messages: [{ role: "user", content: "Analyze this problem" }],
});

for await (const event of stream) {
  if (event.type === "content_block_start") {
    switch (event.content_block.type) {
      case "thinking":
        console.log("\n[Thinking...]");
        break;
      case "text":
        console.log("\n[Response:]");
        break;
    }
  }
}
```

Add a `content_block_delta` handler to the same loop to print the content under each header.